**Q: Our team spends a fair amount on the Claude API, and right now someone checks the numbers by hand. Is there a way to get this data from code, and what do people usually build with it?**

Yes. The Usage & Cost Admin API gives you programmatic access to your organization's Claude API usage and cost data. It requires an Admin API key from the Claude Console.

Teams commonly use it in four ways:

- **Usage monitoring:** tracking consumption patterns and optimizing costs.
- **Cost attribution:** allocating expenses across teams or projects by workspace, including chargebacks.
- **Cache analysis:** measuring cache efficiency and improving it.
- **Financial reporting:** producing executive summaries and budget reports.

A script can therefore fetch the figures that your colleague now checks by hand and feed them into whichever of these reports you need.